**`resumption_token_check_unavailable`**

`resumption_token_check_unavailable` is a Claude API beta Messages error that returns HTTP 529. It means the server cannot check `resumption.token` for a temporary reason. The token stays usable, and the caller sends the same request again. The other four listed resumption errors (`resumption_request_changed`, `resumption_token_invalid`, `resumption_token_required` and `resumption_token_unusable`) all return HTTP 400.

```
error_code: "resumption_token_check_unavailable"
details: BetaResumptionTokenCheckUnavailableErrorDetails
```